**Our developers keep their own Claude Code config files. If IT pushes a policy, can someone just override it locally or with a command-line flag?**

Generally, no. Managed settings are the settings your organization deploys to every developer's machine, and Claude Code applies them above every other level. A value in a user, project, or local settings file does not override them, and neither does a value passed with `--settings`.

There is one kind of exception. For a few security-sensitive settings, a stricter value from a lower level still counts. In those cases a developer's tighter choice is honored alongside the organization's policy.